The Intuit QuickBooks Plugin for Claude analyzes three aspects of a business's finances: profitability, cash flow and balance sheet health. It also answers two everyday questions about money moving in and out, showing who owes the business money and which of its bills are coming due.